After a flagged request pushed his Claude Code session onto another model, a QA engineer can't tell which effort level he is now working at. He has been guessing from the look of the answers and considers restarting just to be sure.

Two commands settle it inside the session. This one shows the level set for the session:

```
/effort status
```

This one changes it:

```
/effort
```

Checking is worthwhile because automatic model fallback, which re-runs safety-flagged requests on another model, keeps the flagged request's effort level, and that can differ from the new model's default. A session on Opus 5.5 at `medium` stays at `medium` on Opus 4.8, whose default is `high`. Once he chooses a level, the carried-over one no longer applies. If his organization caps effort for that model, levels above the cap aren't offered in the `/effort` picker.